**Why does `import pandas` work under `python3` but not under `python3.12` in my Managed Agents cloud sandbox? I thought the libraries were shared.**

They aren't shared. In a Claude Managed Agents (beta) cloud sandbox, the Anthropic-managed container used by `cloud` environments, the common Python libraries are installed for just one interpreter: the default `python3`, which is Python 3.11. Versions 3.10, 3.12, and 3.13 are present but don't get those libraries.

The set includes NumPy, pandas, and Matplotlib for data work, and openpyxl, python-docx, python-pptx, and pypdf for documents. The simplest fix is to run scripts that need them with the default interpreter:

```bash
python3 analyze.py
```